Four models make up the whole difference between the advisor model lists of the Claude API and Claude Platform on AWS. The advisor is the beta feature in which one model gives strategic guidance to another during generation. The four appear on the Claude API for both Managed Agents and the Messages API, and they are missing from both lists on Claude Platform on AWS, so switching API there does not help. They are Claude Mythos Preview, Claude Mythos 5, Claude Mythos 5.1 and Claude Mythos 5.2.